Jonas, a platform engineer, compares his user `settings.json` with the copy that a resumed TypeScript agent run actually uses. The plugin and marketplace entries are gone, and he suspects a bug in his storage adapter.

The adapter is not responsible. When the TypeScript Claude Agent SDK resumes from a `SessionStore`, the adapter that mirrors transcripts to external storage, it copies the user `settings.json` into a temporary config directory and deliberately removes keys that misbehave under such a directory:

- `enabledPlugins`
- `extraKnownMarketplaces`
- `additionalMarketplaces`, which is an alias of `extraKnownMarketplaces`
- any `CLAUDE_CONFIG_DIR` inside the file's `env` block

Auth configured in settings, such as `apiKeyHelper`, still works on the resumed run. If Jonas checks an older deployment, he may see `additionalMarketplaces` survive in the copy, because the SDK did not strip that alias before Agent SDK v0.3.232.